# Q&A: Setting Up the Zoom Video SDK in React Native with the Zoom Plugin's Setup Guide

The Zoom plugin is a partner-built Claude plugin in Anthropic's knowledge-work-plugins GitHub repository. It is meant for planning, building and debugging Zoom integrations. The questions below concern its setup guide for using the Zoom Video SDK in a React Native app.

---

**Which npm package gives me Zoom's Video SDK in React Native?**

The package is `@zoom/react-native-videosdk`, the React Native wrapper for the Zoom Video SDK. The Zoom plugin's React Native Video SDK setup guide, found in Anthropic's knowledge-work-plugins GitHub repository, makes installing it the first step:

```bash
npm install @zoom/react-native-videosdk
```

After the install, the guide moves on to wrapping the app in a provider component and then to the native Android and iOS prerequisites, so running this command is only the start of the setup.

---

**I'm pretty new to React Native and I've just installed Zoom's Video SDK package. Do I need to change anything at the top level of my app before I use it?**

Yes. The Zoom plugin's setup guide has you wrap the whole app in a component called `ZoomVideoSdkProvider` and pass it a `config` object:

```tsx
<ZoomVideoSdkProvider
  config={{
    domain: 'zoom.us',
    enableLog: true,
    appGroupId: '<ios-app-group-if-needed>',
  }}
>
  <App />
</ZoomVideoSdkProvider>
```

In the guide's example, `domain` is set to `'zoom.us'` and `enableLog` is `true`. The third key, `appGroupId`, holds an iOS app group, and the placeholder text marks it as something you supply only if you need it. Your `<App />` component sits inside the provider as its child.

---

**I assumed that once the Zoom Video SDK package is installed and the provider is in place, my React Native app can join a session with no server work. Is that right?**

No, a server piece comes first. The Zoom plugin's React Native Video SDK setup guide says to implement a backend endpoint that signs JWTs (JSON Web Tokens) before the app joins a session.

That endpoint is one of three items in what the guide calls the platform baseline. The other two are on the app side: configure the Android and iOS native prerequisites described in the package docs, and check that your React Native version and toolchain are compatible with the version of the `@zoom/react-native-videosdk` wrapper you installed.

---

**My Android build of a Zoom Video SDK React Native app is flaky on Windows and keeps regenerating `build.ninja`. The project lives many folders deep. Could the path really matter?**

It could. According to the Zoom plugin's React Native Video SDK setup guide, deeply nested paths on Windows can trigger instability in the native CMake and Gradle build. The guide gives two examples of where this shows up: reanimated build trees and repeated regeneration of `build.ninja`, which matches what you are seeing.

Its recommendation is to prefer a short workspace path for Android builds on Windows. The example it gives is:

```
C:\temp\rn-video-sdk-example
```

The guide says deep paths *can* cause this trouble, so moving the project is a reasonable thing to try.

---

**Running a Zoom Video SDK React Native app on Android from the command line. Where do I tell the build about my Android SDK folder?**

Set it in `android/local.properties`, using the `sdk.dir` key. The Zoom plugin's React Native Video SDK setup guide says to make sure that file points to your Android SDK directory for command-line runs. Its example is for Windows:

```properties
sdk.dir=C\:\\Users\\<user>\\AppData\\Local\\Android\\Sdk
```

Look at how the path is written. The colon after the drive letter is escaped with a backslash (`C\:`), and every backslash between folders is doubled. Replace `<user>` with your own Windows user name, or adjust the path if your SDK is installed somewhere else.

---

**If I launch `react-native run-android` from a shell for my Zoom Video SDK app, I still need to set Android environment variables myself, correct?**

Correct. For shell-driven runs, the Zoom plugin's React Native Video SDK setup guide says to export or set the Android environment variables before you run `react-native run-android`. It lists three things:

- `ANDROID_HOME`
- `ANDROID_SDK_ROOT`
- `PATH`, which must include `platform-tools`

The guide places this in the same step as pointing `sdk.dir` in `android/local.properties` at the Android SDK directory, so for a shell-driven Android run you handle both the properties file and these variables.

---

**So I copied a sample project out of the Zoom Video SDK sources to use as my starting point, and now Metro can't resolve the SDK package. What did I miss?**

Check how the project declares the SDK dependency. A React Native project copied from the SDK sources may still carry a local relative reference:

```
"@zoom/react-native-videosdk": "../"
```

The Zoom plugin's setup guide warns against keeping that line unless the parent package exists at that exact location. The guide's fix is to pin or install a concrete version instead, which avoids Metro resolution failures. Its example version is `@zoom/react-native-videosdk@2.4.5`. If the parent package really does sit one directory up, the guide's warning does not apply.

---

**To save time, I figured I could ship the Zoom Video SDK secret inside my React Native app and issue one long-lasting token. Is that acceptable?**

The Zoom plugin's React Native Video SDK setup guide says no on both counts. Its security baseline has three rules. First, keep the Video SDK secret out of the mobile app. Second, use short-lived JWTs (JSON Web Tokens) issued per session or user context. Third, validate incoming session inputs on the server side.

These rules fit with the guide's platform baseline, which calls for a backend JWT signing endpoint to be in place before the app joins a session.